**`client.beta.organization.external_storage.delete`: argument, result, refusals**

`external_storage.delete` in the Python SDK accepts an `estrg_...` ID and deletes that External Storage, Anthropic's record of a customer-owned Amazon S3 bucket for Enterprise Frontier Safeguards (EFS, beta). The returned object has an `id`. With status `pending_configuration` or `available`, deletion is immediate. Anthropic refuses the call when the status is `active`, and also for as long as the organization's policy lists the bucket.

```python
client = anthropic.Anthropic()

deleted = client.beta.organization.external_storage.delete(
    "estrg_01SDCCSbTxrXDpWc1phhtcfK"
)

print(f"id: {deleted.id}")
```